**Opening the plugins dialog in the Claude Code VS Code extension**

*Question:* Claude Code in VS Code. Where's the plugin screen?

*Answer:* Type this in the prompt box, the input at the bottom of the chat panel where you write to Claude:

```text
/plugins
```

That opens the plugins dialog of the Claude Code VS Code extension. Plugins add skills, hooks, and MCP servers to Claude Code, and this dialog is where you install them, configure or uninstall them, and manage marketplaces. If the chat panel isn't showing yet, click **Claude Code** in the Status Bar, which opens the panel whether or not a file is open, and then enter `/plugins`.